An owner may want a weekly brief that opens with their own top concern, a month-end close that uses their categories and raises the flags they care about, and a payroll plan informed by who is on the team and how each customer pays. All three come from customizing the Claude for Small Business plugin. The skills that change are, in that order, /monday-brief, /close-month and /plan-payroll.